Each month the finance lead at a Zoom partner company needs a list of the paying plans the business handles, and she asked the team's developer whether that list could be pulled by a program.

In the Zoom Commerce API, the operation for this is `getAllSubscriptions`, which gets the paid subscriptions for a Zoom partner. It is a GET request to the path `/commerce/subscriptions`, and the API's base URL is `https://api.zoom.us/v2`, so the full request is:

```
GET https://api.zoom.us/v2/commerce/subscriptions
```

The word "paid" matters for her report: this operation covers paid subscriptions, and trials have their own endpoint, `GET /commerce/trials`. The developer found the endpoint in `commerce.md`, the Commerce endpoint inventory in the Zoom plugin of anthropics/knowledge-work-plugins, which also advises checking the operation's API Hub page for its exact scopes before implementation.